A private language tutor would like a practice app in which every student has an account, keeps separate progress and can get help from a language model. His last attempt stalled when he had to obtain keys and fill in configuration.

The part of the Tiniest Cloud plugin for Claude that fits this job is called tiny. It is for building and deploying apps, websites, dashboards and reports to Tiniest Cloud. According to its description in the Claude marketplace, Tiniest Cloud gives each one sign-in, per-user storage, backend functions and an LLM (large language model) "with no keys or configuration." Sign-in answers his need for accounts, per-user storage keeps each student's data with that student, and the LLM supplies the language model. The tiny component is included when he adds the Tiniest Cloud plugin through "Add to Claude".